**I assumed the connector list in Claude Enterprise also controls which websites Claude Code can reach. Is it somewhere else?**

Yes, it is a separate control. Claude Code's network reach is governed by the allowed domains of the sandbox used by its sandboxed Bash tool. Those domains are set in Claude Code's managed settings, which your organization's platform lead owns.

The two topics are related. Connectors determine which applications Claude can reach, and allowed domains apply the same question to the network, so raise both in the same conversation and include the platform lead. Anthropic's guide "Configure the sandboxed Bash tool" covers the sandbox's allowed domains.